Before adding any outside tool to Claude, Priya, an operations lead at a furniture wholesaler, likes to know who built it and where it sits in the catalogue. Her team keeps inventory in Teable, and a colleague has suggested the Teable plugin.

Its listing in the Claude marketplace answers both questions. The plugin is made by Teable and appears under two categories, Code and Databases. Its developer tier is Verified. That label has a specific meaning: verified plugins come from developers whose identity Anthropic has verified. For Priya, this confirms that Anthropic has checked the identity of the developer behind the plugin.

The two categories match what the plugin does. It handles database work such as browsing tables, editing records and running read-only SQL, and it handles code work such as building Teable apps locally with the `teable` CLI.